# Review notes on a learner's reflection

A photographer taking Claude Academy's course AI Fluency for Creative Work shared her written reflection for the Creative Value Lens lesson with a study partner. The lens rates creative work on three kinds of value: Expression, Connection, and Distinctiveness. Her lines appear below with the partner's comments.

> "Connection was my hardest rating to justify."

That answers half of the first reflection question. The question goes on to ask whether the difficulty lay in the work or in your honesty about it. Say which one it was for this photo series.

> "The series is authentic because I made every choice in it."

You have covered one of the two parts of authenticity, the decisions in the work itself. The lesson's second part is what the audience perceives, and your note is silent on it. Authenticity ties more directly to Human Connection than to the other two dimensions, and Connection is the rating you struggled with, so this gap is worth a few sentences.

> "The edits took three weekends, so the value is high."

Three weekends tells me what the series cost to make. The course assigns that subject to the Production Lens, the partner tool introduced in the next lesson. The Creative Value Lens describes what the work is for, so the time spent doesn't support a value rating.

> (No entry for the second question.)

The reflection also asks which dimension would hurt most if it changed without your noticing. Pick one of Expression, Connection, or Distinctiveness and explain your choice.